**Which MCP revision succeeded 2025-11-25**

A developer whose Model Context Protocol (MCP) client or server was built against specification revision 2025-11-25 and who wants to move one revision forward is targeting 2026-07-28. No other revision sits between the two, so 2025-11-25 is the "previous revision" that the 2026-07-28 list of changes refers to. That step made the protocol stateless, introduced Multi Round-Trip Requests, and moved experimental tasks out of the core protocol into an official extension.